The end-to-end evaluation in the Claude Cookbook's Retrieval Augmented Generation (RAG) guide, published July 2, 2024, is slow to run. It generates an answer for each of 100 questions and has a judge model grade it. A recorded run, with Claude 3 Haiku generating and Claude 3.5 Sonnet judging, averaged roughly 6 to 7 seconds per question and reached question 89 after about 9.5 minutes. Running the evaluations in full may also hit rate limits, depending on the usage tier, and the full end-to-end evaluation can be skipped to conserve tokens.